"AI Fluency for pK–12 educators," a course on Claude Academy, is the product of a partnership between two organizations. One is Anthropic, the frontier AI safety company that makes Claude. The other is Teach For America, a leadership development organization with a network of more than 72,000 leaders who started in the classroom. The partners drew on research with pK–12 educators about their actual needs, their concerns and their aspirations for adopting AI.